**Q: .NET developer, sometimes Go. I'm hunting for a lowercase `beta` member on the Claude client like the Python snippets use. What should I look for instead?**

Look for the capitalized form. In both the C# and Go SDKs for Claude, the namespace for calling the API with beta features enabled is `client.Beta`, and the list of beta names is called `Betas`.

The list syntax differs between the two languages. In C#:

```csharp
Betas = ["feature1", "feature2"]
```

In Go, the names form a slice of `anthropic.AnthropicBeta`:

```go
Betas: []anthropic.AnthropicBeta{"feature1", "feature2"}
```

Here `feature1` and `feature2` are placeholders for the exact names in each feature's documentation. Either SDK builds the `anthropic-beta` request header from those names, so you don't set it yourself.